Cited, clinician-controlled summaries of a patient's health story appear directly inside Elation Health's electronic health record (EHR) for primary care. The feature that delivers them is called Clinical Insights. One model alone runs it: Anthropic's customer story about Elation Health states that Clinical Insights is now powered exclusively by Claude Haiku 4.5, which took over after the feature's initial launch on a different provider's model.